**Q: Every region reports call themes to product under different names, and it's a mess to compare. I've tuned /call-summary in Claude Cowork to work the way I like. Can other people use my version?**

They can if you share it. Once customized, your /call-summary skill (the Sales plugin skill that clusters call transcripts into themes) carries your taxonomy, your segment splits and your brief format. After you share it, anyone on the CS or sales team can run it on their own calls. The result is that product hears the same theme names from every region.